A video team's sandboxed tool uploads very large files to a server that sometimes stalls, and their developer is choosing between Node and Bun for the host program.

With `tlsTerminate` in Anthropic Sandbox Runtime (srt), the choice matters. Under Node, the runtime holds back a request body when the upstream is not reading. Under Bun, the proxy pauses a tunnel itself once 4 MiB of its request body is buffered, or once the shared 256 MiB is used, but that works only on connections its host hands it. The proxy that `SandboxManager` runs accepts its own connections, and Bun keeps reading them while paused, so the upload is buffered in the SRT process without bound. The srt README calls this a limitation of the runtime and advises Node where a sandboxed process may upload more than the host can hold.